When one specific job calls for playbooks, specialized assistants, and app integrations together, Claude Cowork lets them be installed as one package. The playbooks are called skills, the assistants are called subagents, and the MCP integrations are called connectors. Any combination of these three components can go into the package, and Anthropic's name for that job-focused bundle is a Claude Cowork plugin.